Sending a prompt to Claude Opus 5.5 on Amazon Bedrock's `bedrock-mantle` endpoint from Rust takes three steps: build a client for a region, describe the request, and await the response. The user turn comes from `MessageParam::user`, the request from `MessageCreateParams::new`, and the answer is read with `text()`. The client itself comes from `bedrock_mantle::ClientBuilder`, found under `anthropic::platforms` in the Rust SDK.

```rust
use anthropic::{
    platforms::bedrock_mantle,
    types::messages::{MessageCreateParams, MessageParam},
};

let client = bedrock_mantle::ClientBuilder::from_env()
    .region("us-east-1")
    .build()?;

let params = MessageCreateParams::new(
    "anthropic.claude-opus-5-5",
    [MessageParam::user("Explain borrowing in one sentence.")],
    1024,
);
let reply = client.messages().create(params).await?;
println!("{}", reply.text());
```